**Handling an unfamiliar event type from the Claude for Government Compliance API**

A collector polling Claude for Government audit events may one day receive a `type` value it has never seen. The right response is to pass that event along to the SIEM, because the Compliance API may gain event types over time and rejecting unknown ones would drop audit records. Existing values such as `seat_tier.created` and `tenant.admin_added` put a resource first, then a dot, then an action. That format is the API's `resource.action` naming convention.